**A working day with Task Manager for GoHighLevel**

This timeline follows four skills of Task Manager for GoHighLevel, a plugin in the Claude marketplace, through an illustrative day.

**Morning.** The user asks what to do today. That question is what plan-my-day is meant for, along with questions such as what is on one's list. The skill builds a plan for the day or the week from GoHighLevel tasks, covering those that are overdue, those for today and those for later. It puts them in a sensible order and names the customer behind each one.

**Mid-morning.** Next comes a question about which tasks are late and what a colleague is working on. The find-tasks skill searches open, overdue or done tasks by owner, customer, date or words, and it shows who has how much to do.

**After lunch.** A customer's message calls for a follow-up, so the user writes "remind me" and describes it. Here add-tasks applies. It can create one task or several from plain words, meeting notes or a message, gives each a customer, date, time and owner, and adds them after approval.

**End of day.** The user reports having called one customer and sent something to another. Statements like these, as well as "done", "finished" or a request to tick off or close a task, are the cue for complete-tasks. The skill first shows exactly which tasks are affected and marks them done after approval. It can also open one or several tasks again.